After writing a custom React component for the email-agent demo (anthropics/claude-agent-sdk-demos), a developer registers it under a string key, just as `TaskBoard` is registered under `'task_board'`. The work has two parts: an import of the component and a new key-to-component entry. Both go in `client/components/custom/ComponentRegistry.ts`, where the entry is added to the `componentRegistry` object.

```typescript
import { MyComponent } from './MyComponent';

const componentRegistry = {
  'my_component': MyComponent,
  'task_board': TaskBoard,
};
```